Beyond Instagram, Windsor.ai for Social Media publishes to four other destinations, each with its own post types, per the plugin's Claude marketplace listing. Facebook Pages and LinkedIn company pages receive text and photo posts. Threads receives text and image posts. Google Business Profile receives local posts. All of this is done from Claude through Windsor.ai.